An engineer at a logistics company works on a server where every SSH login passes through software that records the session. She can log in, but her SSH session in Claude Desktop stops at `Setup didn’t finish`, with `[LINE_NOT_RUN]` in square brackets.

The message means that the login worked, but Claude Desktop couldn't copy Claude Code to `~/.claude/remote/` on the server or start it there. For the `[LINE_NOT_RUN]` code, she first does the checks that the message names.

The recorder is worth a look too. A `ForceCommand` wrapper, a command filter or a session recorder can refuse Desktop's commands before her shell runs them. If that is happening, she asks the machine's administrator to let her account's commands through unfiltered. Should the message return, the administrator needs the full text, including the code, and Desktop's logs.